`name` and `enabled` are the two fields that an item of `configs` needs in order to turn off a tool. In Claude Managed Agents (beta `managed-agents-2026-04-01`), `configs` is the array of per-tool settings inside the `agent_toolset_20260401` entry of an agent's `tools`. The `name` string says which tool is meant, and `"enabled": false` switches that tool off. This entry disables `web_search` with one such object and `web_fetch` with another:

```json
{
  "type": "agent_toolset_20260401",
  "configs": [
    { "name": "web_search", "enabled": false },
    { "name": "web_fetch", "enabled": false }
  ]
}
```